**After a key is revoked or expires**

An integration still sending a revoked Claude API key has a credential problem, and so does one whose key has expired or is malformed. A faulty SigV4 signature or bad AWS credentials on Claude Platform on AWS can lead to the same result, as can trouble with Google Cloud credentials on Claude Models on Google Cloud (Anthropic managed). The response to expect in these cases is status 401, whose error type is `authentication_error`. A browser-related CORS 401 is the exception, since the credential isn't at fault there.